# Measuring prompt cache performance in Claude Code

Claude Code sends the full context with every message: the system prompt, project context, and conversation so far. Prompt caching lets the API reuse the unchanged start of that request, called the prefix, instead of processing it again. Two token counts, which the API reports on every response, show how well this reuse is going.

| Field | What it counts | How it is billed |
| - | - | - |
| `cache_creation_input_tokens` | Tokens written to the cache on this turn | Cache write rate |
| `cache_read_input_tokens` | Tokens served from the cache on this turn | The model's cached token rate, below the standard input rate |

The relationship between the two is the useful signal. Many reads relative to writes means caching is working well. Creation counts that stay high turn after turn mean something in the prefix keeps changing.

These numbers can be viewed at three scales.

**Each turn.** A statusline script that reads the `current_usage` object is the most direct way to watch both counts live.

**One session.** The `/usage` command summarizes the session. Once the main conversation has received its first response, the Session block includes a `Prompt cache (main)` line with the hit ratio, the miss count, and whether the cache is warm at that moment. The same figures are available to a status line script through the `prompt_cache` object. The line and the object both need Claude Code v2.1.251 or later.

**A whole organization.** Claude Code's OpenTelemetry exporter reports cache read tokens and cache creation tokens for each user and each session.